A single implementation pass is often enough when the plan behind it is solid. The test for readiness is whether an engineer with no view of the conversation could carry out the change using only the plan. To get there, the AI-native SDLC playbook from Claude Academy advises questioning Claude about possible breakage, the riskiest step, and the alternatives it decided against. This questioning is how a plan from Claude Code plan mode gets interrogated and refined.